**I changed our Agent Proxy's Deployment and ran a check a few seconds later. It passed, so the change is live, right?**

Not necessarily. Until the rollout of the self-hosted Agent Proxy's Kubernetes Deployment is finished, old pods can keep serving requests, and they do so with their old settings, old secrets file, and old request hook. Your check may have passed on one of those pods, in which case it didn't test the change. After any change to the Deployment, wait for the rollout to finish, for example with `kubectl rollout status`, and check the proxy afterward.